Helena manages Claude Desktop on 3P for a furniture manufacturer, where `userPluginMarketplacesEnabled` is `false`. She added the company's plugin repository to the Claude Code managed settings and enabled a plugin from it, yet Claude Code refuses the marketplace.

One more entry is needed. When `userPluginMarketplacesEnabled` is `false`, or when the managed settings already have a `strictKnownMarketplaces` list, the marketplace must appear in two places. Helena takes the `source` object from her `extraKnownMarketplaces` entry:

```json
{ "source": "git", "url": "https://git.acme.example.com/claude-plugins.git" }
```

She adds that same object to `strictKnownMarketplaces` in the same managed settings file. Without it, Claude Code keeps refusing the marketplace that holds her plugin and its hooks, which run at set points in a session.

A `strictKnownMarketplaces` list in the managed settings replaces the one that Claude Desktop supplies; it isn't added to it.